**What ports does the self-hosted Agent Proxy use? I need to know before I write firewall rules.**

On a Linux VM, the standard systemd unit for the self-hosted Agent Proxy (public beta) sets two addresses through environment variables:

```ini
Environment=SELF_HOSTED_AGENT_PROXY_LISTEN_ADDR=:8443
Environment=SELF_HOSTED_AGENT_PROXY_HEALTH_ADDR=127.0.0.1:8081
```

Port 8443 is the listener, where your Claude Code self-hosted runners connect. It should accept connections only from the runners' network or from a TLS terminator in front of the proxy. Port 8081 is the health endpoint, bound to loopback, so you check it on the VM itself with `curl http://127.0.0.1:8081/readyz`.

If your port or file paths differ from these, edit the unit to match. A port below 1024 is a special case with separate instructions for running the Agent Proxy as a service.